A first-time founder has sketched an ambitious AI product and is unsure whether any current model can carry it. She asks a mentor whether other teams began with the same doubt and how they settled on a provider.

The mentor points to Cove, a company that builds a visual workspace for collaborating with AI. Co-founder Stephen Chau described the team's starting point: "We were initially uncertain if LLMs could support our ambitious product vision." LLMs are large language models. Cove evaluated various large language models before selecting Claude. According to the customer case study on claude.com, Claude consistently outperformed alternatives throughout Cove's rigorous testing, and the product went on to use Claude 3.5 Sonnet and Claude 3 Haiku. That result comes from Cove's own tests, for a product whose vision required complex prompting.